**Q: A placeholder rate is only an unconfirmed stand-in, but I'm guessing Claude for Manufacturing still keeps it out of a customer quote. True?**

True. The plugin's outbound document check tells Claude to read the delimited sendable block alone before sending and to reject it if it holds any rate value, confirmed or placeholder, whether it came from an `MFG_*` environment variable or the plant profile. A figure that is one of those values times something also fails.

The same check rejects the word "margin" in any form, including "standard margin applied," a margin percentage or a margin line. It also rejects any description of how a price was arrived at, such as a default rule, a customer-specific rule or a discount tier.